Berth-rental statements at a marina come out of a homemade routine that glues text into a Word template, and it breaks whenever the layout changes. The developer, who already calls `claude-opus-5-5` through the Claude API, starts writing a package of document-handling instructions to upload.

That upload is unnecessary. Anthropic provides pre-built Agent Skills (packaged instructions and resources that Claude uses when relevant) for four common document types, and a Messages API request can reference them by ID:

| Document | `skill_id` |
| --- | --- |
| PowerPoint | `pptx` |
| Excel | `xlsx` |
| Word | `docx` |
| PDF | `pdf` |

For the statements, the request lists an entry in `container.skills` with its `type` and the `skill_id` `docx`. It must also include the code execution tool, since Skills run in that tool's container. A custom Skill only becomes worth building for something specific to the marina, such as its own fee rules.